**`anthropic-beta` left off an unlink call gives `404`**

The `anthropic-beta` header is required by the unlink endpoint of Linked billing (Claude Platform OAuth, a Beta Service), and without it the reply is `404`. The status check, `GET /v1/user_profiles/{id}`, reports its own missing beta header as `400`. On either call, `404` can also mean that no such user profile exists. Below, `ANTHROPIC_AUTH_TOKEN` holds the access token of the app's operator service account.

```bash
curl https://api.anthropic.com/v1/user_profiles/uprof_01HV9Z/unlink \
  -H "authorization: Bearer $ANTHROPIC_AUTH_TOKEN" \
  -H "anthropic-version: 2026-10-21" \
  -H "anthropic-beta: user-profiles-search-2026-08-30" \
  -H "content-type: application/json" \
  -d '{"oauth_app_id": "clid_01ABcDeFgHiJkLmNoPqRsTuV"}'
```